**No class for 402 in Java: what to catch instead**

Some Claude API statuses, 402 among them, have no exception of their own in the Java SDK's `com.anthropic.errors` package. The number still reaches your code. Catch the class that covers every error response, `AnthropicServiceException`, and test the result of `statusCode()`. Logging code that reads the error's type or code must unwrap an `Optional`, because that is what both `type()` and `errorCode()` return.

```java
void report(AnthropicServiceException e) {
    System.out.println("status: " + e.statusCode());
    e.type().ifPresent(t -> System.out.println("type: " + t));
}
```